"Drop `Param`, add `Of`" is the rule a developer of a radio-station playlist utility has been using to name fields when passing Anthropic-defined tools to Claude from Go. It worked twice, then failed for the shell and file-editing tools.

The rule holds for only some tools in the Anthropic Go SDK. `ToolUnionParam`, the wrapper that `Tools` accepts, has an `Of*` field per tool. Web search and code execution mirror their struct names. Bash and text editor do not: their structs begin with `Tool`, and their fields are spelled differently.

```go
Tools: []anthropic.ToolUnionParam{
    // field mirrors the struct
    {OfWebSearchTool20260318: &anthropic.WebSearchTool20260318Param{}},
    {OfCodeExecutionTool20260120: &anthropic.CodeExecutionTool20260120Param{}},
    // field differs from the struct
    {OfBashTool20250124: &anthropic.ToolBash20250124Param{}},
    {OfTextEditor20250728: &anthropic.ToolTextEditor20250728Param{}},
},
```

`OfBashTool20250124` moves `Tool` after `Bash`, and `OfTextEditor20250728` leaves `Tool` out.